**`.severity` in a Claude Approvals condition**

`.severity`, written after a classifier's name, reads the worst open finding from that classifier. Its values are `none`, `minimal`, `low`, `medium`, `high`, and `critical`. A condition using it looks like this:

```text
"repo/api_review.severity >= high"
```

The form needs `findings` listed under `tools` in the classifier's definition, `def.yml`. That entry is the one that lets a run report findings as review threads. Claude Approvals is in public beta for organizations on Team and Enterprise plans.